Workflow runs in Claude Managed Agents have to be ended before their session is archived or deleted. A client has two ways to get there: ask the agent to stop its runs, or wait until each run has ended. The session's status cannot stand in for this step. While a run is open, `sessions.archive()` or `sessions.delete()` might return a 400 on a session that is `idle`, and an archive that goes through ends the run.